Work begun beside a web page can continue later on Claude Mobile, on the web, or in Claude Desktop, because the session belongs to the Claude account and not to one computer. It shows up in history, it uses the same connectors, plugins, and skills as Cowork on desktop, and any skill you save there is usable on every surface. These behaviors come from the Claude in Chrome side panel running as a Claude Cowork session. Max, Ultra, and Team plans have it, Pro plans get it with the rollout, and Enterprise plans need admin enablement.